The surf season has ended, yet a board-rental shop's agent still writes a wave outlook every dawn. The freelancer who set up the timer lost access to the shop's Google Cloud project weeks ago, and the owner assumed the job would fail the next time it tried to run.

That recurring job is a scheduled deployment, a beta feature of Claude Managed Agents on Claude Models on Google Cloud (Anthropic managed), which is the Anthropic-run Claude API reached through a Google Cloud project. The freelancer's access was checked once, when the deployment was created. A deployment doesn't re-check its creator's access on each scheduled run, so the dawn runs go on regardless of what happened to the freelancer's permissions.

To stop the outlooks, someone has to change the deployment itself. Three actions do it: pause the deployment, update it, or archive it.